`zIndex` sets the stacking order of elements in Zoom Apps SDK Layers API immersive mode, with higher values drawn on top. The Zoom plugin's performance tips recommend keeping it low, within the 0-10 range. The same tips recommend clearing unused elements to free resources, and the Layers API provides a clearing call for participants, images and the webview:

```javascript
await zoomSdk.clearParticipant({ participantUUID: 'uuid' });
await zoomSdk.clearImage({ imageId: 'id-from-drawImage-response' });
await zoomSdk.clearWebView();
```